# Design note: what an SSH link can and can't make Claude Desktop do

Claude Desktop v2.110.0 and later accepts `claude://code/new` links with an `ssh_host` parameter, which open the page for starting a session on a remote machine over SSH. Such a link can come from anybody, so Desktop puts four limits on it.

**Selecting the connection needs consent.** Desktop asks the user to confirm before it selects the SSH connection that the link describes.

**The prompt is filled in and stays unsent.** The optional `q` parameter carries URL-encoded text for the prompt box. Desktop writes it into the box and leaves sending to the user. One side effect remains: the link's text takes the place of any text the user hadn't sent.

**Special characters are handled differently from each other.**

| In the prefilled prompt | Treatment |
| - | - |
| Leading `!` | Plain text |
| `@` file mention | Plain text |
| Leading `/` | Can still make the prompt a command, which runs only if the user sends it |

The third row is the exception to watch for. A link author can prefill a command, and the user's decision to send determines whether it runs.

**Organization policy still applies.** `sshHostAllowlist` is a key in Claude Code's managed settings that limits Desktop's SSH sessions to approved hosts. A link can name any host, but it doesn't bypass this key, since Desktop checks the allowlist when it connects.